A front-end lead is tired of running the formatter by hand after each Claude Code session, and of style-only comments cluttering code review when someone forgets.

A hook fits because Claude Code runs it deterministically instead of relying on the model to choose to format. The `PostToolUse` event with an `Edit|Write` matcher runs only after the file-editing tools. He adds this to `.claude/settings.json` in the project root:

```json
{
  "hooks": {
    "PostToolUse": [
      {
        "matcher": "Edit|Write",
        "hooks": [
          {
            "type": "command",
            "command": "f=$(jq -r '.tool_input.file_path') && npx prettier --write --ignore-unknown \"$f\""
          }
        ]
      }
    ]
  }
}
```

The command pulls the edited file's path out of the hook input with `jq`, a JSON parser, and hands that path to Prettier. `jq` has to be installed first: `brew install jq` on macOS, or `apt-get install jq` on Debian and Ubuntu.